Legal Clinic is a plugin listed in the Claude marketplace at claude.com/marketplace/plugins/legal-clinic. According to its listing, it sets up a legal clinic, onboards students, runs structured intake, tracks deadlines with malpractice-aware caution, and hands off cases at semester end. The listing also says the plugin is built within ABA Formal Op. 512.